**Auto-fix and merge conflicts**

Auto-fix in Claude Code responds to CI failures and review comments on a pull request, but it can't react to merge conflicts on its own. The reason is on GitHub's side: no webhook is emitted when the base branch advances and creates a conflict. To resolve one, open the session yourself and ask Claude to rebase.